`data-consolidate`, the Claude for Manufacturing skill that merges plant exports and connector data into a single dataset, is written to keep going when one source has a partial problem. When a file is open and locked, the skill tells Claude to handle it gracefully, name that file, and continue with the rest. When a field that the customer added to NetSuite (one of the ERP systems the skill reads) is missing, the instruction is to report the gap and never hard-fail.